"Native Service Not Responding" is one of the symptoms in "Common Drift and Breaks", the Contact Center troubleshooting guide of the Zoom plugin for Claude. The guide offers three likely causes. SDK initialization may have been executed too late. The channel item may be wrong, which the guide describes as an `entryId` versus `apiKey` mismatch. Listeners or delegates may have been attached only after the service started.